The ID token's claims are what a Sign in with Claude (beta) app examines once the token's signature has passed. The signature, which Anthropic makes with ES256 or RS256, lets the app check that the token is real. Checking the claims is a separate step that comes afterward, whether a library verified the signature or the app's own code did.